Keyless sign-in from GitHub Actions seemed correctly configured for a ski-resort concierge bot, with every setting passed through the job's environment. Yet the step that applies the Terraform changes fails.

The cause lies in how the Anthropic Terraform provider connects to the Claude API. `terraform apply` opens two connections: one to plan and one to apply. By default, the API accepts a given GitHub Actions identity token only one time. With the federation environment variables, the second connection has no saved access token to use.

A federation profile solves this, because a profile saves the access token and the second connection uses it. The developer has the job write its identity token to a file and creates `configs/<name>.json` in the configuration directory, naming the rule, service account, organization, and token file. Setting `ANTHROPIC_PROFILE` to `<name>` selects that profile.